Removal from an Enterprise Admin Console organization causes Anthropic to revoke the developer's Claude Code sign-in. Later sessions don't use the organization's connection, which is its provider or gateway. A session that is already open can keep using the connection until the developer exits it. If the developer didn't sign out beforehand, Claude Code doesn't start on their computer until they run `claude auth logout` or sign in to their own account.